To save the current Claude Code conversation, whether to a file or to the clipboard, run `/export`. When you need something smaller, namely Claude's most recent response or one code block that you select, the command that places it on the clipboard is `/copy`. Both are built-in commands typed at the Claude Code prompt.